Minutes before a meeting, a CFO sees that the export request came back successful with a record count, and asks whether he can tell the room the file is ready. Not yet, according to the `tres-report-create` skill in the TRES Finance plugin for Claude Code.

A TRES Finance export generates asynchronously in the background. An HTTP 200 response with `totalCount`, a field that the triggering GraphQL query returns, only confirms that the query ran. It does not mean a report was created, and it does not mean the file is ready. The skill handles those separately. Step 1c verifies that a report row exists by polling on the exact `exportName`, which catches silent failures. Step 2 polls the report query until the status is `DONE`, after which the presigned download `link` is returned.